"Sandbox," as Claude Managed Agents (beta) uses the word, means an isolated workspace where the agent runs commands and works on files. A container is one example. When the agent uses a cloud environment, the option in which Anthropic runs the sandbox, every session receives a fresh Linux container of its own on Anthropic-managed infrastructure. Common languages, databases, and utilities are installed in that container before the session begins working.